**Lab exercise: a quarter-end reporting job on Claude Fable 5**

**Aim.** Set up Claude Fable 5 to turn a loosely described finance request into a spreadsheet and slides, without excess planning and without a caller stuck waiting.

**Why this model.** Compared with Claude Opus 4.8, Claude Fable 5 does better on enterprise workflows. It follows instructions, stays in scope, and delivers professional-grade financial analysis, spreadsheets, slides, and documents.

**Step 1. Write the request.** Keep it ambiguous on purpose: "Prepare something for the quarter-end meeting. We already agreed to report by region."

**Step 2. Add a guard against overplanning.** Ambiguous tasks can lead Claude Fable 5 to plan more than necessary, so include this text:

```text
When you have enough information to act, act. Do not re-derive facts already established in the conversation, re-litigate a decision the user has already made, or narrate options you will not pursue in user-facing messages. If you are weighing a choice, give a recommendation, not an exhaustive survey. This does not apply to thinking blocks.
```

**Step 3. Avoid blocking.** This job requires gathering context, building, and self-verifying, the combination that makes turns on Claude Fable 5 especially long. Consider having your harness, the code that drives the model, check on the run asynchronously, for example through a scheduled job.

**Step 4. Grade the user-facing reply against the prompt.**
- Did it reopen the decision to report by region?
- Did it work out again any fact that the conversation had settled?
- Did it describe options that it never intended to take?
- Where a choice remained, did it recommend one?

Leave thinking blocks, which hold the model's reasoning, out of the grading, because the prompt's last sentence exempts them.